**`required variable CMA_PG_USER is missing a value`**

`required variable CMA_PG_USER is missing a value` is the error that stops Docker Compose when the database and volume names for self-hosted Claude Managed Agents aren't recorded in `.env`. Running the `keep-names.sh` script again records them. During an upgrade, don't type `CMA_PG_USER` or other names in by hand unless the script's error asks for them. With only that variable, or with a wrong volume name, the stack starts with an empty database.